**`mcp__ide__getDiagnostics`: the only model-visible tool in the JetBrains `ide` server**

`mcp__ide__getDiagnostics` is the name, as seen by hooks, of the single tool that the Claude Code JetBrains plugin's `ide` MCP server exposes to the model. It is read-only. The server hosts several other tools, but those are internal RPC that the Claude Code CLI uses for its own UI, such as opening diffs and reading selections, and they are filtered out before the tool list reaches Claude. The plugin exposes no code-execution tool to the model.